**Workers that keep the conversation or communicate by message**

An ordinary Claude Code subagent starts fresh and returns a final result. When a worker needs everything said so far in the parent conversation, the variant that inherits it in full is the forked subagent, available where fork mode is on. A worker that reports by team messages rather than a returned result is a teammate, which requires agent teams to be enabled and a `name` on the call. Both are launched through the `Agent` tool.